**Three measured cases and the rule each one supports**

Eval-driven optimization of Claude-powered apps has produced a few measured results that explain its measurement rules. The numbers show the shape of what to expect, and each team should re-measure on its own eval.

*The climb that ignored cost.* A hillclimb is a loop that keeps changes which improve a registered objective. In one search the objective was quality only, and cost per deliverable rose by 75%. The optimizer had done what it was asked to do. When the goal is cost subject to quality, three pre-registered adoption gates become the objective: a quality band around the incumbent's held-out score, a cost margin, and evidence of the predicted mechanism. They belong in the plan sign-off.

*The win that shrank.* A result claimed as +9 points came out at +3 once the outputs were re-graded. Graders therefore get audited, and a case that fails in every round is a signal to do so. The grader is the first suspect, ahead of the prompt, and grinding prompt content at that case waits until the audit is done.

*The optimizer that missed and said so.* In a third search the optimizer had to state intervals for its results in advance, along with falsifiers, meaning outcomes that would show a lever to be dead. Both of its round-2 cells (the configurations tested that round) landed just under the intervals. It acknowledged this and re-centered. The falsifier registered for round 3 then caught, cleanly, that the prompt lever produced no win. The general practice is to check outcomes against predicted intervals after every round and to answer misses with shifted, wider intervals in the next.